# Questions from a finance review of Claude Tag spend

Claude Tag, Claude in Slack, bills channel work to the organization's usage balance. These answers help when the figures on its usage page, `claude.ai/admin-settings/usage/claude-tag`, look incomplete.

**A busy channel shows $0.00. Is that an error?**
Not if a promotional credit covers its usage. The usage page reports each channel's spend against its limit for the current billing period, and it leaves covered usage out, showing it as $0.00. The **Spend by channel** table at `claude.ai/analytics/claude-tag` gives list-price spend that includes covered usage.

**Do the channel rows account for everything counted toward our organization limit?**
No. One-to-one DMs from Slack members who haven't connected a Claude account can bill to the organization, and that usage counts toward the organization's spend limit. The per-channel breakdown has rows for channels only, so those DMs are missing from it.

**Which limits can we set?**
There are three. An organization-wide limit caps the total over all channels. A **Default spend limit** covers each channel that lacks its own. A per-channel limit is added from the channel's row in the spend table and works alongside the organization limit.

**Must a channel have its own scope before we cap it?**
No. A channel can take a per-channel limit without one.

**What happens when a limit is about to be exceeded?**
Claude declines work that would go over a limit. It does not truncate the work silently. The person who was blocked can request more usage from their admin in Slack.

**How does the admin know what to fix?**
The notification names the cause, either the usage balance or the limit.